The product lead for an electric bike learns that the battery latch seems to match a rival's patent point for point. He asks the legal team whether production can continue as planned.

The `fto-triage` skill, part of the ip-legal plugin in Anthropic's claude-for-legal repository, sorts its recommended next steps by what the triage found. When every element of an independent claim maps to the product on a literal read, its direction is "Stop and get patent counsel." Under the all-elements rule, a claim is infringed only if the product practices every element of at least one claim, so a full match is the serious case.

The skill lists the typical options: a formal freedom-to-operate (FTO) opinion, a design-around, a license, a validity challenge (IPR/PGR, meaning inter partes review or post-grant review) or, rarely, proceeding at risk. It calls the choice "a business decision informed by counsel."